**Q: ARM nodes, maybe Alpine. Which `claude` binary goes in the Claude Code self-hosted runner image, and can I verify it?**

Change the platform segment of the download URL:

```
https://downloads.claude.ai/claude-code-releases/${CLAUDE_CODE_VERSION}/linux-x64/claude
```

On ARM nodes, replace `linux-x64` with `linux-arm64`. A musl-based image such as Alpine takes `linux-x64-musl` or `linux-arm64-musl`, so Alpine on ARM means `linux-arm64-musl`. Musl images also need extra packages, covered by Claude Code's Alpine Linux setup instructions.

Verification is possible because that URL is the standard Claude Code release location: check the downloaded binary against the release's signed manifest. These runner images are for self-hosted environments, which are in public beta on Team and Enterprise plans.